Sprint planning at a furniture-assembly help app keeps stalling on one question: when Anthropic announces something for the Claude API, how soon can the team schedule work on it? The app reaches Claude through AWS, and the lead developer has been padding every estimate by guesswork.

The answer follows from which AWS offering the app uses. On Claude Platform on AWS, new features typically arrive the same day as on the first-party Claude API. "Typically" matters, and some feature limitations apply, so a ticket should begin by confirming that the feature isn't among them.

On Amazon Bedrock, both `bedrock-mantle` and `bedrock-runtime` follow the Amazon Bedrock release schedule. A team on either one should plan around that schedule and not around the Claude API announcement date. If the app's roadmap depends on picking up features right at launch, Claude Platform on AWS is the offering aligned with Claude API timing.